An indie game developer, Sofia, heard a friend mention "Fable" and wants to try it on her dialogue system with Claude Code. She knows only the name, and isn't sure which versions exist or what exactly to type in her terminal.

Claude Code supports three Fable models. Each has a model ID, the exact string used to select it from the command line:

- Fable 5.2: `claude-fable-5-2`
- Fable 5.1: `claude-fable-5-1`
- Fable 5: `claude-fable-5`

To use Fable 5.2 for a single terminal session, Sofia opens a fresh terminal and passes the ID to the `--model` flag:

```bash
claude --model claude-fable-5-2
```

Swapping in `claude-fable-5-1` or `claude-fable-5` selects Fable 5.1 or Fable 5. The same IDs serve as the value of the `ANTHROPIC_MODEL` environment variable when she wants a default for future terminal sessions.